Claude Sonnet 4.6 costs more in a batch than the Sonnet 5 family does. On the Message Batches API, where Claude Messages requests are processed asynchronously, Sonnet 4.6 is charged $1.50 / MTok for input and $7.50 / MTok for output. Claude Sonnet 5, Claude Sonnet 5.5 and Claude Sonnet 5.6 are each charged $1 / MTok for input and $5 / MTok for output. MTok stands for one million tokens.